**If I disable the key we attached last week, is Anthropic locked out of last year's data too?**

*We've been on Claude Enterprise for a while and only just set up our own key. I assumed it now guards our whole history.*

It doesn't reach back that far. A customer-managed encryption key (CMEK), the key you hold in your own cloud key service for Anthropic to encrypt with, protects only data written after the key takes effect. Last year's data was written before that point, so your key isn't what protects it. Disabling the key stops Anthropic from decrypting the data the key does protect, within about an hour, and that set begins at the moment the key took effect.